**Limits on `name`, `description`, `system` and `metadata`**

`name`, `description`, `system` and `metadata` each have size limits in the beta Create Agent endpoint (`POST /anthropic/v1/agents`) for Claude Managed Agents on Amazon Bedrock. The human-readable `name` is 1 to 256 characters. The `description` of what the agent does can be up to 2048 characters. The `system` prompt can be up to 100,000 characters. Arbitrary key-value `metadata` allows at most 16 pairs, with keys up to 64 characters and values up to 512 characters.